The head of IP at a software company sees a red mark on the eligibility line for a machine learning invention and is ready to drop it. The company, however, plans to file in Europe and Japan too.

The mark came from `/ip-legal:invention-intake`, a skill in the ip-legal plugin of Anthropic's claude-for-legal repository, which notes that § 101 is a US standard. According to the skill, the EPO's "technical effect" test (Art. 52 EPC) is materially more permissive for software and AI inventions than US § 101 post-*Alice*, and JPO and CNIPA also apply different standards. An invention that screens 🔴 under *Alice* may be eligible at those offices. When the practice profile (the plugin's record of the user's practice) includes non-US jurisdictions, the skill has Claude say the screen is US-only and warn: "Don't decline based on US §101 alone if you have EP/JP/CN filing plans."